**Q: I pointed my Claude Managed Agents session at a feature branch that a teammate may have deleted. Would that show up as a clone failure?**

A missing branch has its own error type. In the beta Managed Agents API, a `session.error` event with `error.type` set to `repository_checkout_error` means the requested branch or commit does not exist in the repository. That is the one to expect for a deleted branch or a mistyped commit.

The type `repository_clone_error` means the repository could not be cloned. Both errors include a `message`, a `retry_status` and a `repository_url` that can be null. To see which one occurred, list the session's errors with `GET /v1/sessions/{session_id}/events` and the query parameter `types[]=session.error`.